Finding out which build of the Console session viewer ships with the `ant` CLI takes one shell pipeline, run against the vendored file `internal/sessions/web/viewer/viewer.html.gz` in the anthropics/anthropic-cli repository:

```sh
gunzip -c viewer.html.gz | grep -o '<meta name="session-viewer-build"[^>]*>'
```

Here `gunzip` unpacks the gzipped viewer and `grep` picks out one HTML tag from it. That tag, which identifies the vendored build, is the meta tag named `session-viewer-build`.